Filling in a shared settings file for a bike-rental dispatch agent, a developer has two open questions. How does the job-running machine reach an API address other than the standard one? And how does a separate small web service check that incoming event notifications are genuine?

Self-hosted Claude Managed Agents (beta) has one environment variable for each, and you set both yourself, on different hosts.

`ANTHROPIC_BASE_URL` overrides the default API endpoint. It is optional and belongs on the worker host, the machine that claims and runs sessions:

```bash
export ANTHROPIC_BASE_URL="<alternate API endpoint>"
ant beta:worker poll
```

`ANTHROPIC_WEBHOOK_SIGNING_KEY` verifies incoming webhook payloads. It belongs on the webhook handler host, the service that receives those notifications. The developer therefore splits the file in two, and can omit the base URL wherever the default endpoint is the right one.